Once an educator has drafted personal ethical commitments for AI use, those commitments need a place to be kept. In Claude Academy's AI Fluency for K-12 Educators course, they don't go into a new file. The ethics lesson directs educators to a document they already created: their context document from The 4D Framework lesson. The three commitments, written in the educator's own words, become part of that document.